Only the owner of a Claude-powered app can say which side of a classification tradeoff matters more for the product, and the owner can only say so after seeing it. Suppose variant A catches more true cases and variant B raises fewer false alarms. For that difference to be visible when comparing eval results, the report needs a separate column for every cell of the confusion matrix.